**A retired plugin that lingers on some laptops**

Gareth, an administrator at a construction company, retired an estimating plugin last week. It disappeared from most laptops, but a few site managers say they still have it.

He followed the right procedure. To withdraw a plugin deployed through `org-plugins/`, the system-wide directory that Claude Desktop on 3P loads organization plugins from, an administrator removes the plugin's folder from that directory. On Windows the directory is `C:\Program Files\Claude\org-plugins\`.

What happens next depends on the app version. Claude Desktop 1.46388.1 or later unregisters each user's copy at the next sync, which occurs at launch or when a session starts. Earlier versions leave the copy installed.

Gareth therefore checks two things on each affected laptop: whether Claude Desktop has launched or started a session since the folder was removed, and whether the app is older than 1.46388.1, in which case removing the folder doesn't remove the user's copy.